Converting tabs to spaces in a mounted YAML file, or sorting the rows of a mounted CSV, produces a second file in Claude Managed Agents (beta). The input that the developer placed in the session's sandbox is a read-only copy, so `/mnt/session/uploads/data.csv` stays as it arrived. To work with the sorted or reformatted content, the agent follows the platform's rule for modified versions and writes them to a new path within the sandbox.